**My module imports `httpx` purely to configure the Anthropic client with a proxy and timeouts. What's the smallest edit for SDK 1.x?**

One line. When `httpx` serves only the `anthropic` Python SDK in a module, replace `import httpx` with `import httpx2 as httpx`. SDK 1.x expects objects from `httpx2`, the API-compatible fork of `httpx`, and the alias makes every existing `httpx.` reference point there:

```python
import httpx2 as httpx  # was: import httpx
from anthropic import Anthropic, DefaultHttpxClient

client = Anthropic(
    timeout=httpx.Timeout(60.0, connect=5.0),
    http_client=DefaultHttpxClient(proxy="http://proxy.example", transport=httpx.HTTPTransport(retries=1)),
)
```

The client construction is identical to the 0.x code. Since the module now imports `httpx2` directly, add `httpx2>=2.0` to the project's declared dependencies.